**No answer from the remote machine in a Claude Desktop SSH session**

When your computer can't open an SSH connection to a remote machine, ask whether that machine needs over 30 seconds to respond, and whether an intermediate jump host or a `ProxyCommand` is involved. A yes to either points to the timeout and jump host fixes. A no, or an error that remains afterward, calls for testing with `ssh` in a terminal. Claude Desktop reports this kind of failure as `Connection timed out`, `Connection refused`, `Network error`, `Host unreachable`, `Host did not respond`, `Host name not found`, `Host closed the connection` or `SSH handshake failed`.